**Add from GitHub in the unified Claude experience**

**Add from GitHub** isn't supported in the unified Claude experience. That experience places chat and Claude Cowork in one shared conversation and is available on Pro, Max, and Ultra plans on web, desktop, and mobile, as well as on Team and Enterprise plans where **Chat and Cowork unified** is turned on. The missing GitHub option is one of a handful of features that are absent or behave differently there.